The brand designer at a small museum is tired of generated web pages that all look alike, with everything stacked down the middle and a purple wash behind the title. She asks whether Anthropic's tooling for complex claude.ai artifacts says anything about this. The web-artifacts-builder skill in the anthropics/skills repository does. Its Design & Style Guidelines, labeled "VERY IMPORTANT", tell Claude to avoid what is often referred to as "AI slop". The instruction names four things to avoid: excessive centered layouts, purple gradients, uniform rounded corners, and the Inter font. The wording on layout is "excessive", so the guideline targets overuse of centering. When she reviews an exhibit guide built with web-artifacts-builder, those four items give her a short checklist to compare it against.